**What does the Claude Code extension for VS Code actually let me do? Is it just a chat box?**

It covers a good deal more than chatting. After you install the Claude Code extension in VS Code and sign in, you can talk with Claude, add files to the conversation, and switch between models. You can also review the edits Claude makes and undo them, and you can manage your sessions, meaning your conversations with Claude. The extension connects to other tools as well: MCP (Model Context Protocol) servers, plugins, and Chrome. Installing the extension and signing in are the two steps that come before any of this.